**How far to trust a memory warning**

Elena, a bioinformatics researcher, dispatches a Claude Code background session while a heavy analysis is running. It never starts. Its row in agent view, the research-preview screen opened with `claude agents`, names the exit and adds `possibly low memory — free some up and retry`. She wonders whether this proves she needs more RAM.

It doesn't. The note is a hypothesis and the cause is unconfirmed. Claude Code adds it only when the session's process exited before it finished starting, did so silently (it wrote no error and wasn't stopped by a signal), and the host reported low memory at that moment. Had the process written an error before exiting, the row would show that error instead.

For Elena, the note is a reason to free some memory and retry.